**Questions and answers on early screening in Claude for Legal**

Several commands in Anthropic's Claude for Legal plugins give an early read on an issue. These answers cover ip-legal, privacy-legal and product-legal.

**Does the ip-legal plugin give a freedom-to-operate (FTO) opinion?**
No. Anthropic describes `/ip-legal:fto-triage` as "Freedom-to-operate triage, not an FTO opinion".

**How far does its trademark clearance go?**
`/ip-legal:clearance` is a first pass, made up of knockout plus similar marks.

**Which command says whether a privacy assessment is needed?**
`/privacy-legal:use-case-triage` determines whether a use case calls for a Privacy Impact Assessment (PIA), calls for a GDPR data protection impact assessment (DPIA), or can proceed.

**Does that triage command also write the PIA?**
Generating the PIA is listed under a different command, `/privacy-legal:pia-generation`, which uses house format.

**What handles a quick product question, and what handles a whole launch?**
Quick questions get a fast answer from `/product-legal:is-this-a-problem`. `/product-legal:launch-review` is the full review, measured against framework and calibration. The plugin learns calibration in `/product-legal:cold-start-interview`, which also connects the launch tracker.

**Is there a check for marketing copy?**
Yes. `/product-legal:marketing-claims-review` reviews the copy for claims that need work.

**Can any of these results be relied on directly?**
Anthropic says every output from the plugins is a draft for attorney review, and that the attorney using the plugin is responsible for the legal positions taken.